The owner of a small candle business asks her back-office assistant three things at once: how much she makes on each jar, how many are left, and whether last month's promotion paid for itself. The overview of the business cannot answer any of them. In Anthropic's anthropics/commerce-agents repository, the merchant agent's `performance-insights` skill says the business snapshot, returned by `get_business_snapshot`, does not carry margin, stock or campaign figures. It points the agent to other tools instead. Margin and stock come from `get_pricing_context` and `get_listing`. Campaign spend and revenue come from `get_campaign_performance`. For the candle maker, that means the first two questions are answered from the pricing and listing tools, and the question about the promotion is answered from the campaign tool.